Scores from before and after a grader correction cannot be compared fairly, so all variants of a Claude-powered app under an eval hill-climb need scoring by the corrected grader, not only the newest one. Saved outputs supply the material. Overwriting immediately would erase the evidence of what the fix changed, so the new grades are first set against the old, noting the number of cases that moved and any shift in variant order. In `/claude-api hillclimb` this procedure is re-grading every variant in place.